**Recognizing an `fdis_` identifier**

An identifier such as `fdis_01SDCCSbTxrXDpWc1phhtcfK` appears as the `id` of a federation issuer in the Claude API's sample output for listing issuers. The same object carries `name` and `issuer_url`, the nested objects `jwks` and `poll_status`, and the fields `check_jti`, `max_jwt_lifetime_seconds` and `jwks_polling_disabled_at`. Its `type` field reads `"federation_issuer"`. Objects of this kind are returned by List Federation Issuers, the beta endpoint at `GET /v1/organizations/federation_issuers`.